The closing stretch of the car insurance example in Anthropic's Claude customer support guide starts when the quote generation API tool sends back its result. Claude receives that information, synthesizes it into a natural response and presents the quote to the customer. If the customer has follow-up questions, Claude answers them as needed. It then guides the customer to the next steps in the insurance process and closes out the conversation.